Don't expect Claude Managed Agents to remove a credential placeholder that it declines to fill in. Inside the sandbox, a vaulted environment-variable secret appears as an opaque placeholder. When that string lands in a part of the request where substitution is off, it travels on to the third-party service unchanged: neither replaced with the secret nor deleted. The same holds for a header or a body. Which part counts as off is set by the `header` and `body` booleans of the credential's `injection_location`.